**Very precise coordinates, unexpected redirects**

A drone survey company's developer, Haruto, feeds job-site coordinates with seven decimal places into his homemade forecast lookup. The National Weather Service API answers those requests with redirects, while shorter coordinates go straight through.

The `get_forecast` tool in the Model Context Protocol (MCP) weather server tutorial accounts for this. It uses the Python MCP SDK (2.4.0 or higher, Python 3.11 or higher) and accepts `latitude` from -90 to 90 and `longitude` from -180 to 180. Its first request goes to the forecast grid endpoint under `/points/`, whose response supplies the forecast URL. Because the API redirects coordinates with more than 4 decimal places, the tool rounds both values with the `:.4f` format. In this excerpt from the tool, `make_nws_request` is the helper that fetches JSON and returns `None` on any exception.

```python
NWS_API_BASE = "https://api.weather.gov"

# parameters of get_forecast
latitude: Annotated[float, Field(ge=-90, le=90, description="Latitude of the location")]
longitude: Annotated[float, Field(ge=-180, le=180, description="Longitude of the location")]

# first request
points_url = f"{NWS_API_BASE}/points/{latitude:.4f},{longitude:.4f}"
points_data = await make_nws_request(points_url)
```